A head of talent is writing team guidelines for using Claude with Ashby, the company's applicant tracking system. Reading data is one matter, but she also wants an exact list of the tools that can change something, so that her recruiters know what they are able to ask for.

The Ashby plugin's listing in the Claude marketplace names 16 tools, and four of them are action tools:

- `add_note_to_candidate`
- `change_application_stage`
- `consider_candidate_for_job`
- `create_candidate`

Two of these names echo the listing's description, which mentions "adding notes" and "moving stages" among the actions available directly from the conversation. The remaining 12 tools have names beginning with describe, filter, search or get. She can copy the four names into her guidelines along with the listing's statement that every request and action respects the user's existing permissions.